**Q: Our homemade request-comparison script and the Claude API disagree about which thinking blocks are still valid. Which one do I trust?**

Trust the API. On models with preserved thinking, such as Claude Fable 5.2, a `thinking` block survives only if the conversation before it matches what produced it, and the API's response is the only ground truth for that outcome.

A client-side diff can be wrong in both directions. It can miss what it cannot see, such as media bytes behind a URL or an edit in a part of the request your capture didn't include. It can also flag changes the API tolerates. Use the diff to locate suspects, then confirm them by sending the `thinking-binding-controls-2026-08-01` beta header with `thinking.block_binding.prefix_mismatch_behavior` set to `"drop_block"` and reading the response's report.